Resuming a partly finished cloud migration in a later session depends on having its state saved somewhere. Timestamped migration directories serve that purpose for a workflow that moves Google Cloud Platform infrastructure to Amazon Web Services: progress is tracked in them across sessions, letting the user pick up from the point where they stopped. This is a feature of the Migration to AWS plugin listed on claude.com.